Screening for trial eligibility, detecting adverse events, assembling evidence for a prior authorization, reasoning about care gaps and abstracting records for a registry are grouped together in Anthropic's healthcare plugin as work that rests on one underlying step: structured extraction from clinical notes. The skill that claims this foundational role, describing itself as the extraction primitive beneath all five, is clinical-note-extract in the anthropics/healthcare GitHub repository.